Priya has just taken over as operations lead at a small architecture firm. The firm pays for a Claude Team plan, and one of its contractors also calls Claude through the API. She wants a single place to read up on how Anthropic treats privacy for business accounts like theirs.

That place is the Anthropic Privacy Center at privacy.claude.com, and specifically its collection named "Commercial Customers". The collection is scoped to the API, the Console, and the Team and Enterprise plans, so both the firm's Team plan and the contractor's API use fall inside it. It holds 30 articles.

Priya can open it directly at https://privacy.claude.com/en/collections/10663361-commercial-customers and scan the article titles, which are mostly phrased as questions, such as "Is my data used for model training?" and "How long do you store my organization’s data?"